A board member of a company being sold reads a draft of the last-round letter to bidders. It handles the contract and the funding, but she sees nothing on competition filings, on what happens to senior staff, or on how the board will pick a winner.

The process-letter skill, found in the Investment Banking plugin in Anthropic's anthropics/financial-services repository, includes those subjects in its final bid or second round letter, which gives instructions for submitting binding offers after diligence. Regulatory analysis covers antitrust filing requirements and timeline. Key personnel terms cover employment agreements, compensation and rollover equity. The letter also clarifies what is binding versus non-binding at this stage. Its evaluation criteria explain how bids will be evaluated: price, certainty, speed and fit. These four items complete the skill's list of eight requirements beyond the first-round indication of interest.